**I'm drafting a naming convention for our vault entries. Is every credential in Claude Managed Agents looked up by a name I choose?**

Only one of the two categories works that way. A vault is the store where Anthropic manages credentials on your behalf, and the lookup key depends on the credential type.

Environment-variable credentials, of type `environment_variable`, are keyed by `secret_name`. That value is the env var name itself, so it has to be the variable that your CLI or SDK reads.

MCP credentials, for Model Context Protocol servers, come in the types `mcp_oauth` and `static_bearer`. They are keyed by `mcp_server_url`, so the server's address identifies them. The `name` that you give a server in the agent's `mcp_servers` array is what `mcp_toolset.mcp_server_name` refers to, while credentials are matched to servers by URL.